A CI maintainer named Oluwaseun set an environment variable so that scripted Claude Code runs in a disposable runner could delete critical paths without stalling. His job log captures standard output only, and he cannot tell whether the change took hold.

Claude Code (v2.1.311 or later) reports the status of `CLAUDE_CODE_EVEN_MORE_DANGEROUSLY_SKIP_PERMISSIONS` in a line it prints at startup, and reading that line is the way to check. In a `-p` run, the line goes to stderr, so Oluwaseun has to look at that stream. His teammate, who runs a similar job from an Agent SDK app, must pass the `stderr` option to read it.

The variable removes the prompt for Bash `rm` and `rmdir` on critical paths in `bypassPermissions` mode. Both should use it only in an isolated environment they can afford to lose, since `rm -rf ~` could run unasked.